**When cleanup does not shrink a workbook enough**

Some Excel workbooks stay too large even after you have counted their contents with Workbook Statistics, removed empty-cell formatting with Check Performance, and looked for hidden shapes and pictures in the Selection Pane. Claude for M365 works inside Excel, and very large ranges can slow the app or stop it from responding. The next step in that situation is to copy the sheets you need into a new workbook.